# How to Set Up a Development Copy of Claude Code Base Action

Claude Code Base Action is a GitHub Action that runs Claude Code inside GitHub Actions workflows. Its contributing guide, `base-action/CONTRIBUTING.md` in the anthropics/claude-code-action repository, describes how to prepare a machine for working on it.

## Gather the prerequisites

Four things are required:

1. The Bun runtime.
2. Docker, which is used for running GitHub Actions locally.
3. act, the tool from the nektos/act project. The project's test script, `./test-local.sh`, installs it automatically when it is not present; on macOS, that installation requires Homebrew.
4. An Anthropic API key, which is used for testing.

## Get the code

Fork the repository on GitHub first, then clone your own fork, replacing `your-username` with your GitHub username:

```bash
git clone https://github.com/your-username/claude-code-base-action.git
cd claude-code-base-action
```

## Install dependencies and set the key

From inside the cloned directory, install the dependencies with Bun:

```bash
bun install
```

Next, export your Anthropic API key as an environment variable named `ANTHROPIC_API_KEY`:

```bash
export ANTHROPIC_API_KEY="your-api-key-here"
```

## Confirm that Docker is up

Having Docker installed is not enough. It has to be running before you use `act`, and the guide lists this under its common issues. One command checks it:

```bash
docker ps
```

With the fork cloned, the dependencies installed, the key exported and Docker running, you can run the unit tests with `bun test` and the integration tests with `./test-local.sh`.